**Import and builder of `BetaManagedAgentsGitHubRepositoryResourceParams`**

The package `com.anthropic.models.beta.sessions` in the Anthropic Java SDK contains `BetaManagedAgentsGitHubRepositoryResourceParams`. An instance describes one GitHub repository as a session resource, meaning a repository mounted into a Claude Managed Agents session (a beta API). Its builder accepts `.url(...)`, `.mountPath(...)` and `.authorizationToken(...)`, and `.build()` finishes the object.

```java
import com.anthropic.models.beta.sessions.BetaManagedAgentsGitHubRepositoryResourceParams;

var repo = BetaManagedAgentsGitHubRepositoryResourceParams.builder()
    .url("https://github.com/org/search")
    .mountPath("/workspace/search")
    .authorizationToken("ghp_your_github_token")
    .build();
```